According to Anthropic's guide "The AI investment firm," agents at an investment firm log the reasoning behind what they produce. The guide adds that Claude Code runs with per-user attribution, which ties activity to an individual user, and with sandboxing, which confines it to an isolated environment. Both points are part of the guide's control that everything is recorded.